A news-summarizing service has swapped `claude-fable-5` for `claude-fable-5-2`, and no request returns an error. Its thinking-depth setting, spending forecast, response-time alerts and system prompt all date from months of tuning on the old model. The lead asks what is left to do.

Three checks remain after migrating from Claude Fable 5 to Claude Fable 5.2. First, re-run the effort sweep on the service's own evals, which means comparing results across levels of effort, the parameter that controls how deeply the model thinks. Claude Fable 5.2 supports all five levels and defaults to `high`.

Second, re-baseline cost and latency. Prices changed, from $10 USD input and $50 USD output per million tokens on Claude Fable 5 to $8 USD and $40 USD on Claude Fable 5.2. Third, review the carried-over system prompts, skills and other instructions that were designed for earlier models.